**Masking SSNs, passwords, credit cards and medical records in a Zoom co-browse session**

For SSNs, passwords, credit cards and medical records, the advice is to show the support agent nothing at all. Inputs carrying the class `pii-mask` or `sensitive`, or a `data-private` attribute, are listed for the Zoom Cobrowse SDK together with the mask type `"custom_input"`:

```javascript
piiMask: {
  maskType: "custom_input",
  maskCssSelectors: ".pii-mask, .sensitive, [data-private]"
}
```

The partner-built Zoom plugin in Anthropic's knowledge-work-plugins GitHub repository names this pattern full masking, and its Form Completion Assistant use case marks it as the recommended one.